**Printing Claude base model IDs on Amazon Bedrock from Python**

To see every Claude model that Amazon Bedrock offers, identified by its base model ID (the ID with no `global` or `us` routing prefix), use Boto3, an AWS SDK for Python. Create a client with `service_name="bedrock"`, filter by the provider `anthropic`, and loop over the returned summaries. The output holds base IDs rather than the prefixed inference profile IDs used to call a model. The method that does this is `list_foundation_models`:

```python
import boto3

bedrock = boto3.client(service_name="bedrock")
response = bedrock.list_foundation_models(byProvider="anthropic")

for summary in response["modelSummaries"]:
    print(summary["modelId"])
```